# Decision guide: what to do with what m5-onboard shows you

The m5-onboard skill of Anthropic's cwc-makers plugin flashes UIFlow 2.0 firmware onto M5Stack ESP32 boards. Some of its output calls for action and some only looks alarming.

**A firmware variant has been suggested.** The suggestion comes from `detect.py`, which compares the factory-test partition signature and/or an I2C scan (possible once UIFlow is installed) with `references/hardware_signatures.md`. Names include Basic-16MB, Core2, CoreS3 and Cardputer-Adv. To choose one, pass `onboard.py --variant`, and don't look for a `detect.py --identify` flag, since there is none.

**FLASH is waiting for download mode.** Act. `onboard.py:_wait_for_download_port` asks you to hold BtnG0, tap BtnRST and let it go first, keep holding BtnG0 about 1 more second, then release. Both buttons are small and flush-mounted on the back of a Cardputer-Adv.

- A fully dark screen means success.
- UIFlow booting again means BtnG0 was released too early, so repeat with a longer hold.

**`Lost connection, retrying` appears mid-erase on native USB.** Wait. The skill describes this as intermittent and says esptool recovers.

**The post-flash `watchdog-reset` step fails.** Look for `Hash of data verified` in esptool's stdout. The teardown can fail after a good flash, and `flash.py` counts that specific failure as non-fatal when the line appeared. `onboard.py` next tries `flash.native_reset()`, then manual-RESET coaching if needed.

**Heap-debug lines keep scrolling at the pairing screen.** Do nothing. UIFlow 2.0 prints asyncio diagnostics while it idles there, and the skill says this is normal and not a hang.